**Q: If Claude wraps a weather lookup and a time lookup inside one batch call, I send back two tool results, right?**

Only one. In the Claude Cookbook batch tool pattern (March 5, 2025), `batch_tool` is a meta-tool you define whose input lists invocations of your other tools. A call to it arrives through the Messages API as one `tool_use` block, so it gets one `tool_result`. The Python helper `process_tool_with_maybe_batch` runs each wrapped invocation and joins the outputs with newlines:

```python
import json

def process_tool_with_maybe_batch(tool_name, tool_input):
    if tool_name == "batch_tool":
        results = []
        for invocation in tool_input["invocations"]:
            results.append(
                process_tool_call(invocation["name"], json.loads(invocation["arguments"]))
            )
        return "\n".join(results)
    else:
        return process_tool_call(tool_name, tool_input)
```

`process_tool_call` runs a single tool by name. The joined string becomes the `content` of that one result. Two results are correct when Claude calls `get_weather` and `get_time` directly, as two blocks.